Claude Opus 4.7 at `xhigh` effort is the recommended place to begin for coding, agentic work and exploratory tasks such as repeated tool calling, detailed web search and knowledge-base search. Effort is the token-spending control, and since the API default is `high`, set `output_config.effort` to `xhigh` explicitly in the Messages API. Expect meaningfully higher token usage than at `high`. At `xhigh` or `max`, set a large `max_tokens` so the model has room to think and act across subagents and tool calls. Starting at 64k tokens and tuning from there is reasonable.